**Why the clock line reads `[elapsed 192s / 600s]`**

Elapsed time and budget both appear as whole seconds, which lets an agent find the remainder by subtracting once. Square brackets do nothing except separate the line from the prompt or tool result before it, and without a budget it shortens to `[elapsed 192s]`. In the Claude Cookbook's Python recipe "Multi-agent teams under latency pressure and budgets", `TeamClock.note()` passes time measured from a `time.monotonic()` start to a single renderer, `clock_line`:

```python
def clock_line(elapsed: float, budget: float | None = None) -> str:
    line = f"elapsed {round(elapsed)}s"
    if budget is not None:
        line += f" / {round(budget)}s"
    return f"[{line}]"
```